**I administer Claude Enterprise for my organization and haven't touched any setting for Claude Whiteboards. What did Anthropic say would happen to the default for us?**

Anthropic's general availability announcement for Claude Whiteboards, the shared board where a team brainstorms with Claude, said that on Enterprise plans the feature would turn on by default on January 6. Two conditions were attached. The organization had to be eligible, and it had to be one that had not chosen a setting. If your organization is eligible and had made no choice, it fits the group that the January 6 default covered. The announcement directed readers to the Help Center to get started.